Player chat in an online racing game gets screened by Claude Haiku 5.5, thousands of short messages per hour. Hoping to keep each check brief, the developer limits the model's reasoning to a small token count, and every Claude API request is refused with a 400.

The culprit is `budget_tokens`, the fixed thinking allowance used on older Claude models. Claude Haiku 5.5 rejects it. This model has a single thinking mode, adaptive thinking, and that mode is on by default. Removing the budget therefore fixes the error, and the screener needs no `thinking` argument to get thinking. In the Python SDK:

```python
response = client.messages.create(
    model=HAIKU_MODEL,  # set to Claude Haiku 5.5
    max_tokens=1024,
    messages=[{"role": "user", "content": "Is this chat message abusive? ..."}],
)
```